**Where a Java tool's name, schema and `strict: true` come from**

A tool named `calculate_sum`, complete with a JSON schema and flagged `strict: true` for strict tool use, is what the Claude Java SDK's beta tool runner produces from the `CalculateSum` class below. The SDK snake-cases the class name, generates the schema and input parsing from the class, and adds the strict marking itself. This happens for the input class that you pair with a function in a `BetaRunnableTool`.

```java
@JsonClassDescription("Add two numbers together")
static class CalculateSum {
    @JsonPropertyDescription("First number")
    public double a;

    @JsonPropertyDescription("Second number")
    public double b;
}
```